Two requirements meet at a shipbuilding yard: every connection to the internet goes through a forward proxy at `10.20.0.15:3128`, and the pods that connect Claude to the work-order tools may talk only to approved addresses. The engineer needs to know which address to approve for reaching Anthropic.

In a Helm install of a Claude Enterprise MCP tunnel, connections to Anthropic travel through the forward proxy. When the chart's egress policy is on as well, `networkPolicy.egress.anthropic` must carry the forward proxy's IP ranges and port:

```yaml
networkPolicy:
  egress:
    enabled: true
    anthropic: {port: 3128, cidrs: [10.20.0.15/32]}
    mcpServers:
      - {cidr: 10.0.12.7/32, port: 9000}
```

The `mcpServers` list names the yard's own MCP servers. A team that has a forward proxy but doesn't use the chart's egress policy omits the `networkPolicy` block entirely.